The scopes on an Enterprise Admin API key map onto HTTP methods in the Spend Limits API for Claude Enterprise. Any `GET` endpoint needs `read:spend_limits`. Any `POST` or `DELETE` endpoint needs `write:spend_limits`. The write group contains four operations: setting a per-user override, clearing that override, approving a member's request for a higher limit, and denying such a request.